# Design note: ordering the last steps of a Claude Enterprise wind-down

**Scope.** This note sets the order of the final steps for an organization that has moved from Claude Enterprise to Claude Desktop on 3P, the desktop app running against a third-party inference provider. Several steps remove something that an earlier step depends on.

**1. Final import, then network changes.** Each user copies their own history into the new deployment, and sign-in import needs claude.ai. Users therefore finish their claude.ai work and import one last time on the cutoff date, before any block on claude.ai. Admins retain their access past that date, because final exports and user removal are still ahead.

**2. Exports before any retention change.** The organization runs a final organization export and a final audit log export. Removing users does not reduce the Primary Owner's exports, which still include a removed user's data.

**3. Optional: shorten retention.** A shorter custom data retention period clears stored data sooner. Saving the change schedules everything outside the new period for permanent deletion right away, which is why step 2 must be complete. The shortest period is 30 days. Three things fall outside it: the memory of users already removed, chats in projects (which follow the project retention period), and artifacts published with a public link, which aren't deleted.

**4. Confirm dependencies, then close.** The new deployment may still rely on domain and SSO settings. Admins confirm which ones with the Anthropic account team before closing anything, and then discuss ending the plan. Deleting the organization requires a request from the Primary Owner to Anthropic Support.